**The EFS card shows two storage choices. Does the second one, for Safety Cases and Transcripts, follow the same rule on every platform?**

No. In the Claude Console, **Safety Case and Transcript storage** on the Enterprise Frontier Safeguards (EFS, in beta) card works differently by platform:

* **Claude Platform on AWS:** select your bucket there, in addition to selecting it under **Sealed Safety Data storage**.
* **Claude Platform:** it's optional. You can select your bucket there if the bucket can receive Transcripts and Safety Cases.

Leaving it empty on Claude Platform has a consequence. Without a bucket under it, your team gets Safety Cases only if your organization has access to the Safety Cases API. EFS has your own team review those cases, so check that access before you skip the setting.